An autonomous agent often has to run commands, work with files, consult the web and call outside tools. Those four needs match the four built-in tool categories of Claude Managed Agents (beta): Bash, file operations, web search and fetch, and MCP servers. A developer who adopts this managed harness doesn't have to build a tool execution layer, because Claude runs the tools itself during a session, which is a running agent instance performing a task.